**Two places for system instructions: which is which?**

*I'm reviewing a teammate's Managed Agents code. It sets a prompt on the agent definition and also sends `system.message` events. Aren't those the same thing done twice?*

They're separate mechanisms in Claude Managed Agents (beta). The agent definition's `system` field establishes the top-level system prompt. C# and Go spell that field `System`, and Ruby spells it `system_`. A `system.message` event works on a particular session: on a supported model, the server appends the event's content to that session's system context as a turn with `role: "system"`. The top-level prompt isn't replaced when this happens, so the agent has both the original prompt and the appended text. Your teammate's pattern is sound: a baseline in `system`, mid-session updates through events.